**What a scheduled export should do when everything returns 404**

A manufacturer runs a weekly export of transcripts from sessions on employees' machines. This week every call fails with `Local sessions are not available.`, and the on-call developer is writing a runbook entry.

In the Compliance API, this 404 `not_found_error` means the local session endpoints are unavailable to the parent organization. It can be temporary, and it says nothing about individual session IDs. The runbook needs these steps:

1. Confirm that every call, including `GET /v1/compliance/apps/sessions/local`, returns this message.
2. Keep the queued session IDs.
3. Retry on the next scheduled run.
4. If the response persists, contact the Anthropic representative and include the `request-id` response header.

The export should log `request-id` on failures so the value is ready for the last step. Changing a key, scope, or setting has no effect on this response.